Zingage, the home care AI agent platform that uses Claude as its reasoning layer, cut after-hours labor costs by 82% at one Enterprise Medicaid agency, according to Anthropic's case study on the company. Shift coverage at that agency was maintained at 98%. The case study says Zingage replaced an on-call rotation costing $300K per year at a fraction of the cost. The figure describes that single agency.